**`tools/call` and its two result fields**

`tools/call` is part of the tool calling interface of the Model Context Protocol (MCP), and it allows returning both `content` and `structuredContent` at the same time. The MCP roadmap last updated 2026-11-16 says the interface has served well but singles out this behavior as a problem. Server authors and client authors alike have been confused by it, and implementations have diverged as a result. The maintainers want to spend the roadmap period improving the interface's shape for more consistent semantics, though that is not a firm commitment.